**Verifying another install of an existing tunnel**

Another install of an existing Claude Enterprise MCP tunnel is verified against its own log. Keep repeating the test tool call until this install's `mcp-proxy` log shows `request completed` with status `200` or `202`. More generally, a tunnel spread over several clusters or hosts calls for reading the log on each of them and making the call again until every one has a new line. The exception is a procedure that names which install to test.